# Worked example: a research run with an advisor, from roster to archive

A team uses Claude Managed Agents (beta header `managed-agents-2026-04-01`) with the Python SDK, `anthropic>=0.121.0`. They want a `claude-sonnet-5-5` coordinator that delegates to two specialist agents and can consult `claude-opus-5-5` as an advisor, meaning a stronger model called mid-turn for guidance.

**Defining the agent.** The IDs below are shortened placeholders.

```python
import anthropic

client = anthropic.Anthropic()
BETAS = ["managed-agents-2026-04-01"]

roster = [
    "agent_01Res...",
    {"type": "agent", "id": "agent_01Aud...", "version": 3},
    {"type": "advisor", "model": "claude-opus-5-5"},
]

client.beta.agents.create(
    name="research_coordinator",
    model={"id": "claude-sonnet-5-5"},
    system="Delegate research to your specialists, then synthesize their reports.",
    tools=[{"type": "agent_toolset_20260401"}],
    multiagent={"type": "coordinator", "agents": roster},
    betas=BETAS,
)
```

This roster uses all three entry forms. The first specialist is a bare ID string, the second is an object that adds version 3, and the last entry is the advisor object.

**During the run.** Suppose the coordinator has reached the concurrency bound on child threads when a difficult question comes up. It can consult anyway, since advisor threads are exempt from that bound.

**Reading the events.** The team's log viewer handles `text` and `redacted` content blocks as equally ordinary cases. It prints the advice when text arrives and a marker when a redacted placeholder arrives. They built it this way because Anthropic's redaction policy for an advisor model can change while the API stays the same.

**Finishing.** With `session` and `env` holding the run's session and environment, the team waits for the session to reach idle status and then archives both:

```python
client.beta.sessions.archive(session.id, betas=BETAS)
client.beta.environments.archive(env.id, betas=BETAS)
```